A DevOps engineer keeps finding short-lived test environments left running, and she would like to check on them, tear them down and inspect related settings without leaving Claude. She reads the tool list of TestChimp MCP in the Claude marketplace and finds six names in this area. Two concern ephemeral, meaning temporary, environments: `get-ephemeral-environment-status` and `destroy-ephemeral-environment`. Three concern configuration and mappings: `get-eaas-config`, `get-branch-specific-endpoint-config` and `get-git-folder-mapping`. The last, `get-bunnyshell-workflow-job-logs`, concerns job logs. These sit beside TestChimp MCP's other tools for issues, scenarios and execution reports, so her environment work and her team's test work share one connection to the TestChimp project.